During testing, a dog-training coach app wiped out a chunk of conversation. Its code had asked Claude for a summary on the side and then overwrote the older messages with whatever came back, without checking whether a summary was there.

In background compaction on the Claude API (beta `compact-2026-09-04`, select models), the response's `stop_reason` settles what to do with the history:

- `"compaction"`: the summary was produced. The app drops exactly the messages it sent in the request, counted from the front, and puts the returned message in their place. Turns added since then remain after it.
- Any other value: there is no summary. The request counts as failed and the app keeps the full history as it stands.

The test `if summary.stop_reason == "compaction":` around the replacement prevents the loss. Following a failure, nothing is pending, and a new compaction request may start.